**Worked example: refreshing a Linked billing customer's tokens in Python**

An operator using Linked billing (Claude Platform OAuth, in beta) holds a customer access token that is close to its 1-hour maximum. Before it lapses, the operator's back end trades the refresh token for a new pair at `auth.claude.com`. None of the SDKs covers that host, so the call is plain HTTP. This version uses `httpx2`, which ships with the Anthropic Python SDK.

```python
import os
from pathlib import Path

import httpx2


def refresh_tokens(refresh_token: str) -> dict:
    assertion_file = Path(os.environ["CLIENT_ASSERTION_FILE"])

    response = httpx2.post(
        "https://auth.claude.com/v1/oauth/token",
        json={
            "grant_type": "refresh_token",
            "refresh_token": refresh_token,
            "client_id": "clid_01ABcDeFgHiJkLmNoPqRsTuV",
            "client_assertion_type": "urn:ietf:params:oauth:client-assertion-type:jwt-bearer",
            "client_assertion": assertion_file.read_text().strip(),
        },
        timeout=10,
    )
    if not response.is_success:
        raise RuntimeError(f"Refresh failed: {response.status_code} {response.text}")
    return response.json()
```

The JSON body has two parts. `grant_type` and `refresh_token` state what is being exchanged. `client_id`, `client_assertion_type` and `client_assertion` authenticate the app. The client assertion is a JWT that your identity provider issues for the app's **Expected audience**, read here from the file named by `CLIENT_ASSERTION_FILE`.

The returned dictionary contains `access_token` and `refresh_token`, with `expires_in` and `refresh_token_expires_in` giving each lifetime in seconds. Save the new refresh token before you put the new access token to use, since it takes the place of the one just sent. Callers still holding the older access token lose it within a few minutes.

This function has no failure handling beyond raising an error. Keep automatic retries off for this request, both in the HTTP client and in any proxy on the path. A failed refresh needs a deliberate decision: some retries end the customer's connection, and some failures mean that refreshes for all customers should be paused.